**I'm new to the Clinical Trial Forecast skill. What writing problems is its copy editor supposed to fix?**

The copy-editing prompt of Anthropic's Clinical Trial Forecast skill names two faults: prose that is too terse, and paragraphs that are walls of text.

For walls of text, Claude breaks every long paragraph into paragraphs of 2–4 sentences. Each makes one point and opens with a plain-language sentence saying what the paragraph establishes.

For terseness, Claude turns fragments and stacked parentheticals into full sentences that say what the fact means for the forecast. The prompt illustrates the shape like this:

```text
In <trial>, where …, <n> of <N> placebo patients (<x>%) …, which is why …
```

Citations stay in their bracket form at the end of the sentence.